**Quality that resists being written down**

A model judge works from criteria, and for some Claude app outputs the criteria are hard to put into words. Sound reasoning in a legal brief is an example. Collecting a hundred model-generated grades may then be less valuable than having a person read a few examples. Choose a small curated set for grading by hand, and plan around the fact that such an eval cannot be run as often. This method is the human spot-check.